An online language school asks Priya to keep a live roster of who is in each class, who hosts it and what each person is called. Her app runs on the Zoom Video SDK for Linux, whose C++ callback interface `IZoomVideoSDKDelegate` has five user callbacks. According to the API reference in the partner-built Zoom plugin (anthropics/knowledge-work-plugins), they come in three shapes:

```cpp
virtual void onUserJoin(IZoomVideoSDKUserHelper* pUserHelper,
                       IVideoSDKVector<IZoomVideoSDKUser*>* userList) = 0;
virtual void onUserLeave(IZoomVideoSDKUserHelper* pUserHelper,
                        IVideoSDKVector<IZoomVideoSDKUser*>* userList) = 0;
virtual void onUserHostChanged(IZoomVideoSDKUserHelper* pUserHelper,
                              IZoomVideoSDKUser* pUser) = 0;
virtual void onUserManagerChanged(IZoomVideoSDKUser* pUser) = 0;
virtual void onUserNameChanged(IZoomVideoSDKUser* pUser) = 0;
```

Joins and leaves arrive with the user management helper and a list of users in `IVideoSDKVector`, the SDK's vector collection, so Priya's roster code has to handle a list. A host change passes the helper and one user. Manager and name changes pass only the user.